**Does an MCP extension have to reach Stable before it can become part of the core spec? And what happens to the extension afterward?**

Stable is not a prerequisite. SEP-3392 (created 2026-09-25) lets a Model Context Protocol extension be promoted into the core specification from either Beta or Stable, and both paths require a Standards Track SEP rather than an Extensions Track SEP.

After promotion, the extension is archived at `specification/archived/<name>` in its `ext-<area>` repository. Its protocol changes then follow the core specification's rules, and the Core Maintainers approve them in place of the Extension Maintainer. Implementers can expect the same stability that the core specification gives.